**My dashboard totals outbound input tokens per run, and I labeled that column "task budget used." Anything wrong with that?**

The label is inaccurate, because the two quantities differ. Anthropic's three-request example sends about 20, 7,800 and 13,000 input tokens, roughly 20,820 in all, while Claude's task budget drops by 19,000. Prompt-cached input on requests 2 and 3 was larger still. The totals look close, but they measure different things. Transmitted input repeats the resent history, whereas the budget counts what Claude generates plus content it hasn't seen yet. In request 1, for instance, about 20 tokens were sent and 5,000 were counted. Task budgets are a Claude API beta feature (header `task-budgets-2026-03-13`).